For a helper bot that answers colleagues' questions about building on Claude, a developer at a fishing-charter booking site has been typing out a list of documentation pages by hand. The list is meant to tell a language model what documentation exists, and compiling it is tedious.

Claude Platform publishes such an index itself. The file is called llms.txt, it is a documentation index optimized for LLMs (large language models), and it sits at the root of platform.claude.com, with no `/docs` in the path:

```
https://platform.claude.com/llms.txt
```

The developer can fetch that address and supply the file to the model in place of the hand-typed list. It suits the job because it was prepared with an LLM as the reader. llms.txt is one of Claude Platform's two resources for AI ingestion; the other is the API primer for Claude ingestion, a concise API guide meant for Claude.